**Generated files that are ready for business use**

For a generated spreadsheet, slide deck or report, a practical question is whether it can be used at work right away. The Claude Cookbook's financial applications notebook, published October 15, 2025 and run on `claude-sonnet-5-5`, answers yes: it rates the quality as professional-grade and calls the documents usable immediately in a business setting. The features that create those documents are Claude's Skills for Excel, PowerPoint and PDF.